Get Spend Limit is an endpoint in the beta organization API of the Claude API. It retrieves one spend limit, identified by its ID. The request uses the HTTP GET method, and the ID goes in the last segment of the path:

```
GET /v1/organizations/spend_limits/{spend_limit_id}
```

A spend limit is a configured cap on metered spend for one scope and period, and the endpoint returns it as a `BetaSpendLimit` object.